# The two mutations behind a TRES contact import

The TRES Finance plugin for Claude Code includes a skill called tres-import-contacts, which loads address book entries from a CSV or XLSX file. A contact in this address book is a blockchain address with a name and, optionally, tags. For each row that passes validation, the skill sends up to two GraphQL mutations, which are GraphQL's write operations.

The first mutation sets the name. Its `identifier` argument carries the blockchain address and `labelValue` carries the contact name:

```graphql
mutation SetContactName($identifier: String, $labelValue: String) {
  setCustomAccountName(identifier: $identifier, labelValue: $labelValue) {
    accountTxsSummary {
      accountIdentifier
      displayName
    }
  }
}
```

A second mutation sets tags, and the skill sends it only when the row has tags. Both of its arguments are required, as the `!` marks show:

```graphql
mutation SetContactTags($identifier: String!, $tags: [String]!) {
  setCustomAccountNameLabelTags(identifier: $identifier, tags: $tags) {
    accountTxsSummary {
      accountIdentifier
      displayName
    }
  }
}
```

`setCustomAccountNameLabelTags` is a replace operation. Whatever tags the address had before are overwritten by the list that is sent. The skill does not merge old and new tags, so someone who only wants to add a tag has to combine it with the existing ones first. When an import updates contacts that already have tags, the skill instructs Claude to flag this to the user.

According to the skill, neither mutation needs the address to have appeared in a transaction that TRES knows about. Both work for addresses TRES has never seen, and the address book entry is created regardless.